A logistics company runs its shipment-summary service on Claude Platform on AWS. Several deploy scripts upload and remove the instruction folders that Claude uses, and after a confusing rollback the developer wants a trail of those requests. So far the team has been piecing events together from each script's console output.

The folders are Agent Skills, and the calls that create, version and delete them go to the Skills API. On Claude Platform on AWS, where Skills are stable, those requests are audited through the cloud provider's logs. The logs to enable are AWS CloudTrail data events.

The team has to turn these events on itself. Doing so gives the developer a provider-side way to audit Skills API requests in place of the scripts' own printouts.